StockPilot's reorder-policy skill, in Anthropic's `anthropics/cwc-workshops` repository, ranks at-risk SKUs by tier and then by ascending days of cover within each tier. Tier 1 is stockouts, where `on_hand = 0` at any warehouse, and these always come first. Tier 2 holds SKUs that will stock out before a purchase order arrives (`days_of_cover < lead_time_days`), to be expedited or transferred. Tier 3 is top-100 sellers below reorder point. Tier 4 is routine replenishment of everything else below reorder point. Tier 5, SKUs trending toward reorder, is noted only, with no action.